**Why a scripted Claude Code session is missing from the resume picker**

The picker opened by `claude --resume` omits sessions that came from `claude -p` or from the Agent SDK. With no list entry to select, a failed resume of one of these sessions is diagnosed by re-checking the ID for typos against what the first run printed. A non-interactive run reports it in its `--output-format json` output, in the field named `session_id`.